Before her team's next sprint, an engineering manager at a language school has to list what must be ready so that the new mobile app can join a live video lesson. The app is written in React Native and uses the Zoom Video SDK.

She can take her list from the Zoom plugin's React Native Video SDK setup guide, part of a partner-built plugin in Anthropic's knowledge-work-plugins repository on GitHub. Its platform baseline has three parts:

1. Configure the Android and iOS native prerequisites from the package docs.
2. Make sure the React Native version and toolchain are compatible with the version of the wrapper, `@zoom/react-native-videosdk`.
3. Implement a backend endpoint that signs JWTs (JSON Web Tokens) before session join.

The third item is server work, so she assigns it to a backend engineer and schedules it ahead of any attempt to join a session.